# How to close a compliance review case with no violation (Claude API, curl)

When Anthropic flags an organization's messages, it can send them to the organization as a compliance review case. These steps close such a case with the beta Respond to Review Case endpoint after you find that no policy was violated.

1. **Get a suitable key.** The endpoint can be called with an Admin API key that has the `write:compliance_review_cases` scope. Put the key in `ANTHROPIC_API_KEY`.
2. **Set the case ID.** Case IDs are strings that look like `rvc_...`. Store yours in `CASE_ID`; it fills the `case_id` path parameter.
3. **Confirm your conclusion.** Your response closes the case permanently, because closed cases can't be reopened, and only the first response counts.
4. **Send the request.** The smallest body holds only `determination`:

```bash
curl https://api.anthropic.com/v1/compliance/review/cases/$CASE_ID/respond \
    -H 'Content-Type: application/json' \
    -H 'anthropic-version: 2026-10-21' \
    -H "Authorization: Bearer $ANTHROPIC_API_KEY" \
    -d '{
          "determination": "no_violation"
        }'
```

The call is a POST. Both the `anthropic-version` header and the `anthropic-beta` header are optional for this endpoint; the command above sends the first and omits the second.

5. **Repeat the request if you never saw the reply.** Sending it again is safe. When the case is already closed and its stored response has the same field values as your request, the API answers 200 and changes nothing. The order of items within lists doesn't affect that match.